`peer-video-state-change` fires in the Zoom Video SDK for Web when a remote participant starts or stops video. The payload has an `action` of `'Start'` or `'Stop'` and the numeric `userId` of that participant. The events reference in the partner-built Zoom plugin for Claude marks the event as critical, with the instruction to use it to render or remove remote videos.

```typescript
client.on('peer-video-state-change', (payload: {
  action: 'Start' | 'Stop';
  userId: number;
}) => {});
```